`mcp_server_url` is the key on an MCP credential stored in a Claude Managed Agents vault (beta), where a vault is one end user's collection of credentials. When the agent connects to an MCP server at that URL during a session, the token is injected automatically. If none of the session's vaults has a credential whose `mcp_server_url` matches the server, the connection is still attempted, but without authentication. That attempt errors if the server requires authentication.